**`task.cancel` as the signal handler for `handle_item()`**

`task.cancel` is the handler to register for `SIGINT` and `SIGTERM` in a Python `EnvironmentWorker` entrypoint, the SDK worker that runs inside a self-hosted Claude Managed Agents (beta) sandbox. Canceling the `handle_item()` task when the container is stopped lets the worker upload changed memory files and remove the store directories before it exits.

```python
import asyncio
import contextlib
import signal
from anthropic import AsyncAnthropic
from anthropic.lib.environments import EnvironmentWorker


async def main() -> None:
    async with AsyncAnthropic() as client:
        worker = EnvironmentWorker(client, workdir="/workspace")
        task = asyncio.create_task(worker.handle_item())
        loop = asyncio.get_running_loop()
        for signum in (signal.SIGINT, signal.SIGTERM):
            loop.add_signal_handler(signum, task.cancel)
        with contextlib.suppress(asyncio.CancelledError):
            await task


asyncio.run(main())
```